An Anthropic service account (`svac_...`) is the `target` that a Workload Identity Federation rule maps matching workloads to. For SPIFFE workloads spread across namespaces, create one service account and one federation rule for each namespace that needs the Claude API. Do not stretch an existing rule's `subject_prefix` until it spans several namespaces. The rule for `inference`, for instance, keeps matching `spiffe://prod.example.com/ns/inference/*` and keeps its own service account, while another namespace gets a new rule and a new account.